# Worked example: choosing a Claude API configuration for a phone line

The Claude Cookbook "Latency Optimization on the Claude API" (November 2, 2026) tested 32 agent settings and chose one for a phone line. Settings had to get at least 95% of tasks right, and those that passed were ranked by p90 time to first token (TTFT), the wait before any response appears, taken at the 90th percentile. Time to last token (TTLT) is the wait for the entire response.

| Setting | Correct | p90 TTFT | p90 TTLT | Cost per task |
|---|---|---|---|---|
| Opus 5.5, low effort, fast mode | 98.8% | 0.65s | 6.0s | $0.069 |
| Sonnet 5.5, medium effort, bigger pages | 95.9% | 0.65s | 11.1s | $0.0175 |

The first row was the pick. The second was the option for when cost is a constraint: it started just as quickly at about a quarter of the price, but a caller waited 5.1 seconds longer at p90 for the full answer. "Bigger pages" means that long tool results come back in larger pages.

The two rows tied on TTFT because the first token depended on whether the first call did any thinking. Prefetching the claim or choosing Haiku 5.5 made that call think and delayed the first token. Model size and effort barely mattered, and bigger pages did not seem to change TTFT much.

These figures have limits. The workload was synthetic and its tools answered instantly, so real lookups add waits that the numbers omit. Testing focused on 5.5 models and the Messages API. Output speed, thinking and settings such as fast mode can differ in other model generations, and the Agent SDK, Claude Code and other frameworks have latency levers of their own that were not covered.